The SDK for Claude Managed Agents works against either deployment, hosted or self-hosted, because a self-hosted server uses the hosted service's routes, event stream, and error format. That shared interface doesn't make the deployments identical. Before an application moves, review four kinds of difference: features that only the self-hosted server has, hosted features that it lacks, features that behave differently, and features that need a server setting first. Web tools and fast mode are examples of features that also depend on the inference provider.